**Q: If we buy a SaaS tool built on someone else's model, reviewing the SaaS vendor's contract is enough for vendor-ai-review, isn't it?**

No. The "stacked-vendor accountability" check in the vendor-ai-review skill of Anthropic's claude-for-legal repository first asks what kind of vendor this is. It may be the model provider (e.g., Anthropic, OpenAI, Google, Meta), a deployer of someone else's model (e.g., a SaaS wrapper of Claude, ChatGPT or Gemini), or a reseller of infrastructure-hosted foundation models (Anthropic-on-Bedrock, Claude-on-Vertex, OpenAI-on-Azure).

For deployers and resellers, two vendors' terms are in play: the contract under review and the upstream model provider's terms. The skill's instruction is "Do not review the two contracts in isolation."